**Can I work out whether Claude's browser use tool is HIPAA eligible just by trying it? Send one test call, see if it's accepted?**

That test tells you nothing, because the call isn't blocked on HIPAA grounds. The browser use tool, which lets Claude navigate and act on webpages in a browser your application runs, has a HIPAA status of Not eligible and is not covered under HIPAA readiness. Messages API requests that include it still go through. A request carrying this entry can return a normal response while sitting outside HIPAA readiness:

```json
"tools": [{"type": "browser_toolset_20260801"}]
```

Acceptance and coverage are separate matters here. Go by the published status, which is Not eligible, and ignore whether the response succeeded.